**Bad credential or withheld proof?**

An API key turned away at the outset, with no checkpoint yet verified, counts as a setup problem. Refusal to prove that an event from your Activity Feed is in the Access Transparency transparency log (beta) counts as a failed verification, to be handled as a security finding. `axt-verify` encodes the difference: the early `401` or `403` yields exit status `2`, while an inclusion proof refused with `400`, `401`, or `403` yields exit status `1`.